**Code for the SDK messaging pattern**

SDK messaging, the serverless sync pattern in the Collaborative Apps guide of the Zoom plugin (Anthropic's knowledge-work-plugins repository), takes three steps. The app awaits `zoomSdk.connect()`. It sends each state change through `zoomSdk.postMessage`, with the data turned into a string by `JSON.stringify` and placed in `payload`. It listens for `onMessage` and parses `event.payload` with `JSON.parse`.

```javascript
await zoomSdk.connect();

// Send state change
await zoomSdk.postMessage({
  payload: JSON.stringify({ type: 'vote', option: 'A' })
});

// Receive state changes
zoomSdk.addEventListener('onMessage', (event) => {
  const data = JSON.parse(event.payload);
  applyChange(data);
});
```